**Decision guide: choosing where to read Claude Code usage**

The right reporting tool depends on how developers sign in to Claude Code and how quickly you need the numbers.

| Situation | Option | Availability |
| --- | --- | --- |
| Usage authenticated against a Claude Console organization, daily reports | Claude Code Analytics API | Tracks usage on the Claude API only |
| Subscription sign-ins, data through an API | Claude Enterprise Analytics API | Claude Enterprise organizations only |
| Subscription sign-ins, viewed in a dashboard | Analytics dashboard in claude.ai | Team and Enterprise plans |
| Subscription sign-ins on any plan | OpenTelemetry export | Works on any plan |
| Real-time monitoring, custom metrics, alerting | Claude Code's OpenTelemetry integration | Consider it in place of the Claude Code Analytics API |

Start with the sign-in method. The Claude Code Analytics API, an Admin API endpoint, leaves out people who log in with Pro, Max, Team, or Enterprise subscriptions, because their usage is attributed to their claude.ai organization.

Next, look at the plan. An Enterprise organization can pick any of the three subscription options. A Team organization cannot use the Claude Enterprise Analytics API, which leaves the claude.ai dashboard and OpenTelemetry. For Pro or Max sign-ins, OpenTelemetry export is the one option of the three that applies.

Finally, consider timing. The Claude Code Analytics API aggregates its metrics per day and has no real-time mode, so even an organization fully covered by it should look at OpenTelemetry when it needs live data or alerts.